Claude's analysis of her company's feedback put advanced keyboard shortcuts near the top, and Aisha, a product director, is doubtful. She rarely hears ordinary customers mention them.

Claude reports what is in the data, but judging whether the sample represents the real user base is Aisha's job. Several echo chamber effects can skew feedback. Power users may leave more of it than typical users. Enterprise customers have dedicated account managers who channel their complaints. In NPS (Net Promoter Score) surveys, promoters write thoughtful comments while detractors just pick a number.

Claude can help expose the skew. Aisha asks:

```
What's the breakdown of feedback by user segment? Are we
over-indexed on hearing from any particular group?
```

With the breakdown in hand, she decides how much weight the shortcut requests deserve.